Allowing a connector to read data while blocking it from writing is one restriction admins can set when deploying Claude Cowork. More generally, they can choose which actions stay available inside each MCP (Model Context Protocol) connector. The settings live in the admin console and take effect across the whole organization. Anthropic introduced this capability on April 9, 2026 under the name per tool connector controls.